**Three Zoom WebSockets Variables Compared**

Not every variable in a Zoom WebSockets integration is a plain required key. The websockets skill in the partner-built Zoom plugin for Claude (GitHub repository anthropics/knowledge-work-plugins) treats three of them as special cases, each on different terms.

| Variable | Status in the skill | Origin |
| --- | --- | --- |
| `ZOOM_ACCOUNT_ID` | Standard `.env` key, required in S2S OAuth mode | Zoom Marketplace, Server-to-Server OAuth app credentials |
| `ZOOM_SUBSCRIPTION_ID` | Standard `.env` key, required after setup | Subscription create API response |
| `ZOOM_ACCESS_TOKEN` | Runtime-only value | Listed apart from the standard keys |

For `ZOOM_ACCOUNT_ID`, the condition is the authentication mode. A service app that runs in Server-to-Server (S2S) OAuth mode needs it for the account-level token grant, and the developer looks it up among the Server-to-Server OAuth app credentials in Zoom Marketplace.

With `ZOOM_SUBSCRIPTION_ID`, the condition is timing. It holds a persisted subscription identifier that serves to reconnect or resume a subscription, and it is needed once setup is done. The skill notes specifically that the Marketplace UI does not supply it. The subscription create API returns the value, and the app stores it after making that call.

`ZOOM_ACCESS_TOKEN` differs from both in category. The skill does not place it in the table of standard `.env` keys at all and lists it as a runtime-only value.

As an example, a developer building a service app in S2S OAuth mode would copy the account ID from Zoom Marketplace, have the app save the subscription identifier from the API response, and treat the access token as runtime-only.